**New to prompting, so maybe a silly question: people make fewer errors when reminded to look over their work. Shouldn't the same reminder help Claude Opus 5?**

It doesn't help with this model. Claude Opus 5 is already good at catching and fixing its own mistakes, and it does so with no prompt asking for it. A line like "double-check your answer" or "re-verify before responding" requests a re-check that the model performs anyway. The instruction compounds with that built-in behavior, so you pay more and the results do not improve.

Leave those lines out of new prompts for Claude Opus 5, and delete them from any prompt or template you carried over from an earlier model.